**Q: I'm seeing colored notes from Claude on my diff that aren't regular comments. What are those, and why is one gray?**

Those are annotations. When Code Review, the managed service in which Claude reviews GitHub pull requests, has a finding tied to a line but didn't post it as an inline comment, the finding shows up as an annotation on the lines concerned in the **Files changed** tab.

The color gives the severity:

- red for Important findings, bugs that should be fixed before merging
- yellow for nits, minor issues worth fixing
- gray for pre-existing bugs, which were in the codebase before this pull request

Your gray annotation therefore marks a bug that existed before your change.